Explaining `=A1+B1` shouldn't take as much deliberation as untangling a nested lookup, says the developer of a spreadsheet add-on, and she searches the Messages API for a way to tell Claude Sonnet 5.6 how hard to reason on each formula.

The setting is effort, passed inside `output_config`. For Claude Sonnet 5.6 it is the only request parameter that controls how much the model thinks. The `thinking` field can't do the job, because this model accepts only the `"adaptive"` type, with no budget and no off switch. In Python:

```python
response = client.messages.create(
    model="claude-sonnet-5-6",
    max_tokens=4096,
    messages=[{"role": "user", "content": "Explain this formula: =A1+B1"}],
    output_config={"effort": "medium"},
)
```

The default effort on Claude Sonnet 5.6 is `medium`. Her add-on can send `"low"` for simple formulas and `"high"` for tangled ones.